**Two roads to non-blocking Claude requests in Java**

To send a message without holding the current thread until Claude replies, a Java developer has a choice. One road keeps the synchronous `AnthropicClient` that the application already has and inserts `client.async()` before `messages()`. The other creates an `AnthropicClientAsync` from the beginning through `AnthropicOkHttpClientAsync.fromEnv()`. Both roads in the Anthropic Java SDK end at the same return type, a `CompletableFuture<Message>`. Here is the first:

```java
AnthropicClient client = AnthropicOkHttpClient.fromEnv();

MessageCreateParams params = MessageCreateParams.builder()
    .maxTokens(1024L)
    .addUserMessage("Name three rivers in Europe")
    .model(Model.CLAUDE_OPUS_5_6)
    .build();

CompletableFuture<Message> reply = client.async().messages().create(params);
```